@quickdesign/cli v0.4 is a planned release on the README roadmap of QuickDesign's command-line interface and is not marked complete. Its one listed item is local-file sources: a file on disk could be passed as input, for example `--image ./foo.jpg`, with the CLI uploading it automatically to R2.